Claude for Foundation Models, the Swift package that offers Claude through Apple's Foundation Models framework, has beta status on the Claude API. It targets the framework's server-side language model API, which arrived in the OS 27 betas. The APIs might change while the beta lasts.